**Provenance and caps in the commerce-agents merchant agent**

Provenance and caps are both scoped per session in the reference merchant agent of Anthropic's anthropics/commerce-agents repository. Provenance here refers to the rule that staging accepts only listing and campaign ids that tools returned during the session, a check made in `merchant_agent/gates.py`. In a marketplace the result is that a session can stage changes against the listings its own tools returned and against no others.